**Q: My understanding is that everything Claude executes in Claude Desktop stays inside a VM on Claude for Government. Can I write that in our assessment?**

Only for two of the three modes. In Cowork, and during the file-analysis steps in Chat, Claude Desktop runs shell commands and model-written code inside a dedicated local virtual machine. On Claude for Government, that sandbox is always the execution path for the code and shell commands Claude runs in Chat and Cowork. Code sessions, the desktop mode for software development, are the exception: they run on the workstation itself rather than in the virtual machine. Your assessment should treat Code separately and avoid any blanket statement that all execution is inside the VM.